**Read tools and write tools in the bolna connector: a comparison**

The bolna connector lets Claude work with agents on Bolna, a voice AI platform for phone-calling agents. Its marketplace listing sorts the connector's functions into two groups. Read tools retrieve information, and write tools change agents.

| | Read tools | Write tools |
|---|---|---|
| Number of functions | Six | Three |
| Agents | List agents; get agent details | Create an agent; update an agent's prompts and settings; delete an agent |
| Calls | List call history; get call details and transcript | None |
| Batches | List call batches | None |
| Account | Get account info and wallet balance | None |

The read group spans four subjects: agents, calls, batches and the account. The write group has a single subject, since each of its three functions acts on an agent.

In total the connector exposes nine tools, under these names:

- `create_agent`
- `delete_agent`
- `get_agent`
- `get_execution`
- `get_user_info`
- `list_agent_executions`
- `list_agents`
- `list_batches`
- `update_agent`

Three of the names begin with a verb of change: `create_agent`, `update_agent` and `delete_agent`. They match the three write functions. The other six begin with either `get_` or `list_`, three of each, which equals the number of read functions. Five of the nine names act on agents directly, namely `create_agent`, `delete_agent`, `get_agent`, `list_agents` and `update_agent`.